**Q: When I `@`-mention a file in Claude Code, is that file the only thing that enters the context?**

No. An `@` file reference in Claude Code also brings `CLAUDE.md` files into context: the one in the referenced file's own directory and those in its parent directories. Take this prompt:

```text
Explain the logic in @src/utils/auth.js
```

Along with the content of `auth.js` (if it fits the Read tool's token limit, 25,000 tokens by default), Claude Code adds a `CLAUDE.md` located in `src/utils`, as well as any in the directories above it, such as `src`.